Breweries using a batch-log analysis agent get an email every morning asking them to sign in to Claude again, because the token from their last visit expired within 1 hour. The developer built that email as a stopgap.

Refresh tokens replace it. With Linked billing (beta, Claude API), where customers pay through their own Claude organization, a refresh token gets new access tokens without asking the customer again. Breweries that already linked can be given one:

1. On the app's **Permissions** tab in the Claude Console, turn on **Offline access**.
2. Have each brewery approve again, with its existing user profile and without unlinking, asking for the scopes `billing:attribution offline_access`.
3. Overwrite the stored connection ID with the new one that the code exchange returns.

Requests sent in the few minutes after the scope change can get `invalid_scope`; wait and resend.